**Q: I've put `Read` in my allow list and even wrote a PreToolUse hook that returns `"allow"`. Claude Code still asks before reading from a UNC share. What am I missing?**

Nothing is misconfigured. From Claude Code v2.1.292 onward, neither mechanism removes the prompt for a network-path read, meaning a read from a Windows UNC path like `\\server\share\file` or a `/net` automount path on macOS and Linux.

An allow rule doesn't pre-approve such a read, even a rule that covers the whole tool, such as `Read`. A PreToolUse hook returning `"allow"` doesn't skip the prompt either. Auto mode, where a classifier normally reviews actions in your place, is no way around it: the prompt is shown to you, and the classifier doesn't decide the read. Giving the share a local path avoids this prompt.